**Questions from MCP gateway owners about agent identity keys**

These answers are for people who run a system that accepts tokens from a self-hosted Claude Managed Agents server.

*What does my gateway receive?*
It gets a short-lived JSON Web Token (JWT), signed by the Managed Agents server, that names the agent making the MCP call. Your MCP server or gateway is the *receiver*. It checks the token against public keys that the server's operator publishes, which lets it give every agent its own access.

*What happens in a planned key change?*
The operator publishes the new key first and holds off signing with it until all receivers have it. The previous key remains published until the tokens that it signed have expired, which the operator handles with the `published_key_files` setting.

*The operator says the key leaked. Is my gateway safe once a new key set is published?*
Not yet. Your gateway trusts the leaked key until it obtains the new set, so fetch it or paste it in immediately. Next, confirm that all of your instances have dropped the leaked key. Then revoke every session or credential that you issued for that operator's tokens.

*I administer an authorization server. Does this concern me?*
It does when the deployment uses workload authorization grants. In a planned change or a leak, each authorization server is treated as a receiver, along with the client registration for each `client_id` setting. The operator should send you every key set that gets published.